`BetaManagedAgentsDeploymentInitialEvent` is an event sent to a session immediately after the session is created, as part of a Managed Agents deployment in the Claude API's beta Deployments API. It supports three event types: `user.message`, `user.define_outcome` and `system.message`. Its params counterpart, `BetaManagedAgentsDeploymentInitialEventParams`, supports the same three.

```text
BetaManagedAgentsDeploymentInitialEvent = BetaManagedAgentsDeploymentUserMessageEvent or BetaManagedAgentsDeploymentUserDefineOutcomeEvent or BetaManagedAgentsDeploymentSystemMessageEvent
```